After her company changed internet providers, Lindiwe has to swap 300 old branch address blocks for 300 new ones in its Claude Console organization. The finished list would be no longer than before, yet her single request is rejected.

The limit she hit counts changes, not list size. One call to the Claude API's Replace IP Allowlist endpoint, `POST /v1/organizations/ip_allowlist`, can add and remove up to 450 ranges in total. Her 300 additions plus 300 removals make 600, so the call returns 400 `ip_allowlist_too_many_changes`.

Lindiwe splits the work over several requests, for example 300 additions and then 300 removals. Each request still sends the full `ip_ranges` list, plus the `ip_ranges_version` from the read or replace it is based on. The IP Allowlist API is in beta and needs `anthropic-beta: admin-ip-allowlist-2026-10-22`.